Supervision and competence duties, according to Anthropic, apply to Claude just as they apply to any tool a lawyer uses. In practice they take the form of keeping a lawyer in the loop, verifying Claude's output against primary sources, and documenting AI use. Anthropic adds that this same posture keeps the work on the right side of unauthorized-practice questions, which are surfacing where people use AI tools in place of a lawyer. This is Anthropic's perspective and does not constitute legal advice.